**Bash sandboxing in Claude Code**

Bash sandboxing is a Claude Code feature that restricts the shell commands Claude runs. It sets two kinds of limits: where those commands can write, and which websites and servers they can connect to. You turn the feature on yourself, and you can change the limits afterward. Bash sandboxing isn't a security boundary, so it should not be treated as one even when it is turned on and working.